An enterprise admin responsible for Claude's add-ins in Microsoft 365 may want to audit activity, see how the add-ins are used, and follow what is being spent. Each need has a matching capability. Auditing is provided through OpenTelemetry audit, usage is covered by usage analytics, and cost is covered by spend tracking. All three are offered for Claude for M365, which spans Excel, PowerPoint, Word, and Outlook.